# Design note: observing Claude API calls from a Python service

**Goal.** Our service calls the Claude API through the Anthropic Python SDK, and we want visibility into the requests that it sends. The SDK offers logging and OpenTelemetry tracing.

**Logging.** The SDK writes through Python's standard library `logging` module. It is switched on with the environment variable `ANTHROPIC_LOG`, set to one of two levels:

- `info` produces a log line for each request.
- `debug` additionally records request bodies.

**Default level.** We run the service at `info`, because one line per request is enough to see traffic.

```bash
export ANTHROPIC_LOG=info
```

**When to use `debug`.** Engineers turn on the more detailed level when they need to inspect what was actually sent:

```bash
export ANTHROPIC_LOG=debug
```

Since request bodies are logged at this level, our prompts end up in the output. Debug logs can contain credentials too, so they have to stay private.

**Tracing.** Once the application registers an OpenTelemetry tracer provider, the SDK emits a span for each request that it sends. We plan to register a provider and send those spans to our observability platform.

**Per-call metadata.** Where code needs a response header directly, it calls the method through the `.with_raw_response` property, as in `response = client.messages.with_raw_response.create(...)`. It then reads `response.headers.get("request-id")` and obtains the normal message object from `response.parse()`.